**Five mistaken assumptions about GitHub-hosted skills in Claude Managed Agents**

Claude Managed Agents (beta) can discover skills, meaning directories with a `SKILL.md` instruction file, in a repository that a cloud-sandbox session mounts through a `github_repository` resource. This route is separate from Amazon Bedrock, where skills come from folders. Each assumption below is wrong.

*"The skills still have to be uploaded and listed on the agent."* Neither step is needed. Skills kept in the root `.claude/skills` directory stay with the code and become available at session start without an upload or an entry in the agent's `skills` array (`Skills` in C# and Go). No review happens before they load, which is the reason to mount trusted repositories only.

*"Mounting a repository replaces the attached skills."* Discovered skills and those attached through the `skills` array are usable in the same session. An agent can have the pre-built `xlsx` skill attached and also get `release-process` from the repository.

*"When two skills share a name, one of them wins."* Both remain available. That holds for a clash with an attached skill and for a clash with a skill from a second mounted repository. The agent receives each under its own path.

*"Pushing a fix updates the running session."* Discovery runs one time, at the start, against the checked-out state. That state is the resource's `checkout` branch or commit if one is set, and the default branch otherwise. A fix pushed afterward needs a fresh session.

*"Skills in a private repository need their own credentials."* The resource's `authorization_token` covers them, using the same personal access token flow as every other repository mount. The token has to have access to the private repository in question.